**Briefing: What Must Be True Before `k12-lesson-differentiation` Makes a Document**

**Scope.** `k12-lesson-differentiation` is one of the agent skills included with Claude for Teachers, published in Anthropic's k12-teacher-skills repository. Whichever path it takes, the skill loads `references/output.md` at Step 5, ahead of making any document. That output contract sets hard requirements for what the four documents contain. It leaves their look to `rendering/claude-artifact.md` or `rendering/docx.md`.

**Gate.** Claude is told to run all cross-checks and to hold off on every document until each item passes.

**Tasks must be printed.** Under the plan-to-tier half of check O6 (artifact alignment), whatever the teacher plan says students do needs a student-facing block on at least one tier document. That covers tier problems, the exit ticket, the anchor activity and anything given to early finishers. The anchor activity goes on all three tiers by way of `from_shared: anchor_activity`. A description in the plan alone is a failure.

**Materials must be within reach.** The tiers run on what the teacher already holds. A resource named in a worksheet or the plan qualifies in one of three ways:

- It is a printed block in the package.
- It is equipment the classroom has.
- It is sourced, with exact title and source given, plus a link when one could be confirmed.

Harder-to-get items are excluded unless the teacher steered toward them. A task built on a visual either prints that visual on its worksheet or is rewritten.

**Grouping must be justified.** Check P8 requires the plan's `Flexible Grouping` section to state the basis for tier assignments, and blank or generic wording fails. "Default profile applied — no diagnostic data available" is an accepted basis, as are a specific prior exit ticket and a diagnostic score. The section must explicitly call the assignments revisable on this lesson's formative evidence, not a standing ability track.